A code-review bot sometimes changes Claude models partway through a pull-request thread. Assuming that one model's reasoning would confuse another or add cost, the developer wrote a function that removes all earlier reasoning at each switch.

That function should be deleted. Thinking blocks, the `content` entries holding Claude's reasoning and its encrypted signature, should be sent to the Claude API even when another model produced them. The API drops the blocks that the current model can't read and charges nothing for the dropped ones. Some models can read each other's blocks, so blanket removal can discard reasoning that would have carried over. Stripping the blocks in application code also loses a fallback credit.

At a switch, the bot keeps each earlier response's `content` in `messages` as an unchanged assistant message and lets the API do the sorting.